**Mod values lost after `/clear`, `/resume`, or `/branch`**

Running `/branch`, `/clear`, or `/resume` in Claude Code can make a mod forget a value, or overwrite a saved one with its default. Two things combine to cause it: the command puts `$.state` back to its defaults, and there's no second `session.start` event to trigger the mod's loading code. The fix is to read the saved value back in from a hook on `classic.SessionStart`.